A confident wrong number is the worst thing it can produce, says Anthropic's wage-hour-qa skill in the claude-for-legal employment-legal plugin. To prevent one, Claude stops and asks the user before running a back-pay calculation if it lacks any of these: the state jurisdiction, the willfulness posture, the breakdown of bonuses, or whether the overtime hours were already paid at straight time. A gap in even one of the four triggers the question.